Each container for the Claude API's code execution tool, the isolated environment where Claude's code runs on Anthropic's infrastructure, has fixed resources and a set lifetime. It offers 1 CPU, 5 GiB RAM and 5 GiB disk. It persists for 30 days, and it can be reused across requests instead of serving only the request that created it.